**Q: What's the security center in Claude Enterprise, and is it out yet?**

Anthropic announced on December 9, 2026 that the security center was generally available for Claude Enterprise customers. It compares your organization's settings for Claude Enterprise with Anthropic's configuration best practices. In the security center you can see the status of each control, record attestations for controls that Claude can't check, and download a PDF report. Viewing it isn't limited to Owners, because role-based access controls let an organization create a custom role, such as a security auditor, for people who need to look at it.